`thinking.block_binding.prefix_mismatch_behavior` is a beta Claude API setting that lets a conversation continue after the 400 error for a thinking block "bound to a different conversation". Set it to `"drop_block"` and send the `thinking-binding-controls-2026-08-01` beta header with it. Both belong on the retry and on every later request in that conversation.

```json
{
  "thinking": {
    "type": "adaptive",
    "block_binding": {"prefix_mismatch_behavior": "drop_block"}
  }
}
```

The example uses adaptive thinking, the only type with which `block_binding` works on Claude Sonnet 5.5 and Claude Haiku 5.5.